# Keeping a full copy of local Cowork tasks

Earlier Cowork tasks that ran on your own machine remain there so you can complete them, and you might want a copy of all that work. Check the home screen of Claude Desktop for a card that mentions those tasks. If one is displayed, you can save a copy of everything by choosing **Export Cowork data**.